Because Anthropic signs its releases, a platform engineer at a music label assumes that Docker would refuse a tampered image. She is about to upgrade the software that links the royalty-catalog MCP server to claude.ai, behind the label's forward proxy.

The assumption is wrong for a Claude Enterprise MCP tunnel. Anthropic's release workflow does sign the Helm chart and both images, `tunnel-gateway` (the proxy) and `tunnel-client`. However, Helm, Argo CD, and Docker don't check these signatures. She has to check them herself with cosign 3 or later before each install or upgrade, using `cosign verify` for signatures and `cosign verify-attestation` for provenance.

One more step applies to her. The label built images for its forward proxy on an earlier release. Images built on a release different from the verified one must be built again on the release she verifies.